**A private, open-ended plugin catalog on every machine**

An organization may want its Claude Code plugins kept in a private repository, may expect the list to grow from one plugin to many, and may want an administrator to make the catalog mandatory on all machines. One mechanism covers all three wishes: the organization's own plugin marketplace, a repository containing `.claude-plugin/marketplace.json`. It can stay private, it holds any number of plugin entries, and requiring it across every machine is something an administrator can do.